**Worked example: checking, requesting and tracking time off with UKG Bryte**

This example follows an employee and her manager as they use UKG Bryte, a plugin that makes UKG HR (human resources) and workforce data available in Claude. The plugin is in Beta Early Access, for which UKG customer administrators can apply, so the example assumes that their organization's application has led to access. Both people use their own UKG sign-in, and each sees only what their own UKG permissions allow.

1. **Checking the balance.** The employee wants a few days off and asks how much time she has. UKG Bryte can read her time-off balance from UKG. It can also read her accrual history, the record of how that balance built up.
2. **Making the request.** She asks to request the days. Submitting time-off requests is the plugin's write capability, meaning the action in which it sends something to UKG. The submission happens only after she confirms the details, so until she does, no request is submitted.
3. **Tracking the request.** Later she asks where the request stands. Request status is among the time-off data that the plugin can read.
4. **The manager's view.** Her manager asks about the team as a whole. For managers, UKG Bryte can read team balances, team requests and time-off schedules.

Of these four steps, three involve reading data. Only the second involves writing, and it is the one that depends on the user's confirmation.